Three people at a language-course company could run the script that registers each partner school with Anthropic, and the team lead needs to know whose access is enough. The script creates Claude API user profiles, which are records with a `uprof_` ID that let Anthropic tell one end customer's traffic from another's.

A credential that creates or manages user profiles needs a sufficient role. If it belongs to a person, that person needs the developer, admin, owner, or primary owner role in the organization. If the team uses a service account instead, the developer or admin role works, held in either the organization or the workspace.

The credential is an access token with the `workspace:developer` scope for the organization that serves the schools. No Admin API key is needed. Sending an existing ID takes less: any credential from that organization that can call the Messages API works.